**How to look for a provider with the Rula Connector for Claude**

The Rula Connector is an integration listed on the Claude marketplace (claude.com) that can be added to Claude to find a mental health provider who takes the user's insurance.

1. **Rule out an emergency first.** Rula's listing states that the connector is not for use in emergencies. For emotional distress or a suicidal crisis, call or text 988. For a medical emergency, call 911.
2. **Add the connector.** Use the "Add to Claude" link on Rula's marketplace listing.
3. **Search on two criteria.** The connector supports searching by specialty and by insurance carrier.
4. **Browse the results.** The providers shown are licensed mental healthcare providers. Rula says they can see a patient as soon as the next day, but location and insurance affect what is available.

The connector supplies five tools, which are the named operations it makes available in Claude:

```
get_provider
get_provider_slots
list_accepted_insurances
search_providers
start_booking
```

Two of the tool names begin with `get`, and the other three begin with `list`, `search` and `start`. Three of the five refer to providers (`get_provider`, `get_provider_slots` and `search_providers`), one refers to accepted insurances (`list_accepted_insurances`), and one refers to booking (`start_booking`).